**`docker compose run --rm setup` finished. What do I put in for `TUNNEL_DOMAIN` and `TUNNEL_TOKEN`? Do I copy them from the Claude Console?**

You don't need to copy them. In the programmatic-access Docker Compose install of MCP tunnels on Claude Platform (research preview), the setup component saves both values as files in your deployment directory: `data/tunnel-domain` and `data/tunnel-token`. Each one is needed at a different moment. Export the domain first, because the proxy config in `config/mcp-proxy.yaml` uses it:

```bash
export TUNNEL_DOMAIN=$(sudo cat data/tunnel-domain)
```

Export the token just before you bring the stack up:

```bash
export TUNNEL_TOKEN=$(sudo cat data/tunnel-token)
docker compose up -d
```

The compose file reads `TUNNEL_TOKEN` from the host environment with no default, so run that export again in every fresh shell and after a reboot.